At Fatima's manufacturing company, Windows PCs run only programs on an approved list. She maintains that list and has been asked to clear whatever Claude Desktop needs to reach remote servers through the PC's own `ssh` program.

For Claude Desktop's SSH remote sessions with the OpenSSH client, her application control policy has to allow two OpenSSH programs: the `ssh.exe` that the version check found, and the `ssh-keygen.exe` beside it. The version check means running `ssh -V` as the user and looking for `OpenSSH_for_Windows_` 9.4 or later, then trying `%SystemRoot%\System32\OpenSSH` and `%ProgramFiles%\OpenSSH`. If `sshClientPath` is set, she checks that program instead.

On her test PC the usable copy is in `%SystemRoot%\System32\OpenSSH`, so she allows both files there. She also allows Claude Desktop's sign-in helpers, `claude-ssh-askpass.exe`, `claude-ssh-broker.exe`, and `claude-ssh-proxy.exe`, by their publisher, `Anthropic, PBC`.